Priya leads developer tooling at a game studio. Her support queue keeps filling with Claude Code problems that trace back to a hook someone added in their own setup or a skill committed to a single repository. She has been asking people in chat to stop adding them.

Claude Code can enforce this with `strictPluginOnlyCustomization`, which blocks skills, agents, hooks and MCP servers from user and project sources. If Priya wants to block only one kind, four sub-keys each cover a single type: `strictPluginOnlyCustomization.agents`, `strictPluginOnlyCustomization.hooks`, `strictPluginOnlyCustomization.mcp` and `strictPluginOnlyCustomization.skills`. For her hook trouble, the `.hooks` sub-key is the narrow choice.

The parent key and all four sub-keys have the Managed scope, so they work only in the managed settings that her organization deploys. They don't belong in `~/.claude/settings.json`, `.claude/settings.json` or `.claude/settings.local.json`.